**Q: I'm helping three colleagues set up Claude Desktop on 3P with Claude Platform on AWS, and Test connection fails differently for each: one gets a 400, one a 401, and one is told the host can't be found. Where do I look?**

Each result points to its own check.

- **HTTP 400:** Confirm that the workspace ID, which starts with `wrkspc_`, was entered in full.
- **HTTP 401:** Make sure the key is current and that the region entered is the workspace's own region.
- **Host not found:** Look for a typo in the region, which should read like `us-west-2`.

You can compare both the ID and the region against the AWS Console, under **Claude Platform on AWS > Workspaces**.